**Does having a BAA with Anthropic help an organization qualify for Enterprise Frontier Safeguards, on Claude Platform or through a cloud provider?**

It doesn't. On Claude Platform, accepting the terms opens Enterprise Frontier Safeguards (EFS, the beta Zero Data Retention offering) only to organizations that don't process protected health information (PHI). Holding a Business Associate Agreement (BAA) with Anthropic leaves that condition unchanged.

On two cloud platforms, a BAA stands in the way of access for now. With a BAA, EFS is not currently available on Claude Models on Google Cloud (Google managed), and it is not currently available on Amazon Bedrock.